A consultant is valuing a privately held manufacturer and has to put a rate on its borrowing. He also needs to reflect tax in that rate.

The initiating-coverage skill in Anthropic's anthropics/financial-services repository covers both points in Task 3 (Valuation Analysis). In general, cost of debt is the current borrowing rate or the implied yield on the company's bonds. For private companies the skill gives this formula, with the spread based on rating:

```
Cost of Debt = Risk-Free Rate + Credit Spread (based on rating)
```

The risk-free rate in Task 3 is the current 10-year Treasury yield. After-tax cost of debt is the pre-tax cost multiplied by (1 - tax rate). The skill's example starts from 6.5% pre-tax:

```
Cost of Debt (after-tax) = 6.5% × (1 - 25% tax rate) = 4.875%
```

The consultant adds his spread to the Treasury yield, then applies the manufacturer's tax rate.